**Catching what you or Claude overlooked in a Claude Code session**

A second agent that, in the changelog's words, "watches your back" can point out details missed by either the user or Claude. Since version 2.1.287, Claude Code ships this side agent as a built-in mod. Two conditions apply: the session has to be first-party, and telemetry has to be on. Running the following enables the mod, which is called "You should know":

```
/plugin enable cc-plugin-you-should-know@builtin
```